**Building an admin screen of customers whom Anthropic has flagged. Which Claude API calls feed it?**

Those flags are enforcement actions, meaning restrictions or bans that Anthropic places on the user profile you created for an end customer. For the overview, list your user profiles with both `enforcement_status[]=restricted` and `enforcement_status[]=banned`, which finds every profile that has an open action. For a single customer's detail view, retrieve the profile with `GET /v1/user_profiles/{id}`.

Pagination needs care. A list response can contain fewer profiles than `limit`, or none at all, while more pages remain. A short or empty page therefore doesn't mark the end of the list. Request pages until `next_page` is `null`.